`'truncated'` is an example value of `status`, a string field on `RepResult` in hillclimb state schema v2 (the claude-api skill's `state.json` format for eval reports). A `RepResult` describes one repetition, or rep, of a variant on a case. The field is present only when the rep did not finish `'ok'`, and in that situation `scores` is the empty object.

```json
{ "rep": 2, "status": "truncated", "scores": {} }
```

An adapter does not write `"status": "ok"` for a successful rep. It drops the field.